A thread that looks stuck in a Claude Code project, showing as running with no new messages in the project conversation, is usually still working. Claude doesn't post each step a thread takes, and a new cloud thread provisions its cloud environment before Claude begins, so the first update takes a moment. Open the thread to see what it's working on, and if it's waiting on a permission prompt, answer it there. Projects are in public beta on Pro, Max, Ultra, Team, and Enterprise plans.